**Did the channel set this value, or inherit it?**

A setting's value alone doesn't reveal whether a Slack channel chose it. Consider this excerpt from a channel read with inherited values on the beta Claude Tag API for Claude Enterprise organizations:

```json
"model": {
  "type": "slack_channel",
  "slack_channel_id": "slch_011CZkZmRt4vNq8sHbYw2KdX"
},
"guest_policy": { "type": "default" }
```

Here the channel picked its model, while no level set a guest policy, so the built-in one applies. A workspace-level value would show `slack_workspace` plus `slack_workspace_id`, and an organization-wide value from claude.ai would show `slack_default`. These labels are source types, found in the response's `sources` object.